A script that changes a member's role, handles an organization invite, manages a workspace and the people in it, or works with API keys on Claude Platform does so through the Admin API. That same API also reaches service accounts, federation issuers and federation rules, but for those three resource types the caller must authenticate with an `org:admin` access token and no other credential.